Kenji administers a logistics company's Google Cloud project and reaches Claude through Google Cloud (Anthropic managed). He knows the Claude API path for registering an encryption key but can't tell how it maps onto a Google hostname.

The beta Create External Key endpoint creates an external key config, the organization's record of a KMS key that workspaces use to encrypt their data. On Google Cloud (Anthropic managed), Kenji sends a POST to:

```
https://claude.googleapis.com/v1/projects/$ANTHROPIC_GOOGLE_CLOUD_PROJECT/locations/global/claudeOrganization/invoke/v1/organizations/external_keys
```

The URL has two halves. The first names his project through `$ANTHROPIC_GOOGLE_CLOUD_PROJECT`, uses the location `global`, and ends in `claudeOrganization/invoke`. The second is the ordinary Claude API path, `/v1/organizations/external_keys`, appended unchanged, which explains why `/v1` appears twice. He authenticates with `Authorization: Bearer $(gcloud auth application-default print-access-token)`.